**Team or department selector in Claude smart reports**

The team or department selector narrows a smart report (a Claude Enterprise analysis of how people use Claude) to one part of the organization. It is offered during report creation only under one of two conditions. Either the organization has at least one RBAC group, meaning a group that uses role-based permissions, or the organization provisions users through SCIM and the user payload contains department or cost center fields.